**Setting `task_budget.remaining` in Python**

`task_budget.remaining` carries an advisory token budget across client-side compaction, which means your code summarizing or rewriting the message history. The Python snippet tracks spend before compaction in `tokens_spent_so_far` and subtracts it from `total`.

```python
# Tokens spent before compaction, tracked client-side
tokens_spent_so_far = 45000

output_config = {
    "effort": "high",
    "task_budget": {
        "type": "tokens",
        "total": 128000,
        "remaining": 128000 - tokens_spent_so_far,
    },
}
```

Here `remaining` evaluates to 83,000. Task budgets are a Claude API beta, so the request also needs `betas=["task-budgets-2026-03-13"]` and a supported model such as `claude-opus-5-6`.